**Q: I set a separate region for the small/fast model in Claude Code on Bedrock and nothing changed. What am I missing?**

Most likely the model variable that it depends on. `ANTHROPIC_SMALL_FAST_MODEL_AWS_REGION` is an optional environment variable that overrides the AWS region for Claude Code's small/fast model on Bedrock and Mantle. On Bedrock, it has no effect unless `ANTHROPIC_DEFAULT_HAIKU_MODEL` or the deprecated `ANTHROPIC_SMALL_FAST_MODEL` is also set. Prefer the variable that isn't deprecated, and set both, as in this Bash or Zsh example:

```bash
export ANTHROPIC_DEFAULT_HAIKU_MODEL='us.anthropic.claude-haiku-4-5-20251001-v1:0'
export ANTHROPIC_SMALL_FAST_MODEL_AWS_REGION=us-west-2
```